**Each of our regional teams has its own account, and tickets get handed between teams with the Claude conversation attached. That worked on Claude Opus 5. OK on Claude Opus 5.6?**

Only if the receiving team's account is linked to the one where the conversation started. With several accounts, keep each Claude Opus 5.6 conversation in its original account or in a linked one. For your handoffs, record which account opened the conversation and keep routing later turns there, even after another team takes the ticket.

This step applies when you migrate from Claude Opus 5.5, 5, 4.8, 4.7, 4.6, 4.5, or 4.1, or from Claude Sonnet 5. Teams that use a single account have nothing to change here.